A wedding-planning startup has two small programs. A Python script lets an engineer watch each message as Claude checks venue weather, and a TypeScript service shows couples only the finished answer. Both need a way to read what comes back.

Each uses the beta tool runner in Anthropic's SDKs, which runs tools and manages the conversation. In Python, the object returned by `client.beta.messages.tool_runner(...)` can be looped over:

```python
for message in runner:
    print(message)
```

In TypeScript, awaiting the runner gives the final message, whose text blocks can then be printed:

```typescript
const finalMessage = await client.beta.messages.toolRunner({
  model: "claude-opus-5-6",
  max_tokens: 1024,
  tools: [getWeatherTool],
  messages: [{ role: "user", content: "What's the weather like in Paris?" }]
});

for (const block of finalMessage.content) {
  if (block.type === "text") {
    console.log(block.text);
  }
}
```

The `block.type === "text"` check selects the blocks from which `block.text` is read.